Stable is the status of retrying a refused Claude request on another model on all seven platforms that support it. The technique detects `stop_reason: "refusal"` in application code and resends the request to a second model. The platforms are the Claude API, Amazon Bedrock, Amazon Bedrock (bedrock-runtime), Claude Platform on AWS, Claude Models on Google Cloud (Anthropic managed), Claude Models on Google Cloud (Google managed) and Microsoft Foundry.